At a university lab, the systems administrator visited each workstation and restricted file downloads from the cluster inside the app's own settings. A week later, two students had switched the restriction off.

He had set Claude Desktop's `remoteFileDownloads` key in the in-app configuration window, and a user can change a value there. The key, read by Claude Desktop 5.1231.0 or later, decides which files can be downloaded from an SSH host or a WSL Code session. To put `limited` out of the students' reach, he delivers it through device management in a machine-scoped profile or policy, which users can't edit.

He updates every workstation to 5.1231.0 or later first. He also expects a side effect: any profile or policy changes how WSL sessions and shell commands in Code sessions work on the device.